Amazon Bedrock is the exception among the platforms that offer Claude Sonnet 5.5, because its model IDs are prefixed. The ID is `anthropic.claude-sonnet-5-5` on Amazon Bedrock and `global.anthropic.claude-sonnet-5-5` on Amazon Bedrock (bedrock-runtime). Everywhere else it is `claude-sonnet-5-5`: the Claude API, Claude Platform on AWS, Microsoft Foundry, and Claude Models on Google Cloud in both Google managed and Anthropic managed forms.